**Profiling corporate insiders with parallel agents on one disk**

To profile several companies or people from SEC insider filings at once, you can fan out one analyst agent per subject and point them all at the same disk of filing data. For its subject, every agent traces who the insiders are, how their roles and trades changed over time, and where else those people file, then saves a report to the disk without copying the data elsewhere. Anthropic's claude-quickstarts repository shows this pattern in `managed-agents/self-hosted-sandboxes/archil/`, the Archil EDGAR demo, where managed-agent sessions run in Archil persistent sandboxes with the full EDGAR insider-filing history mounted as a directory.